Instead of reserving a flight, a hotel and a tour one at a time, a traveler can receive from Claude one link that books all of them together in a single payment, according to the Claude marketplace listing that offers this. The link comes once the traveler has described the trip to Claude and picked from the real flights, hotels and tours that were found. The plugin doing that finding is AUTONOMAD.